**Q: Which fields go in a form-style MCP elicitation? I figured I'd use one to grab a user's API key too.**

Don't use it for the key. In MCP specification 2026-07-28, `ElicitRequestFormParams`, the form-mode parameters of an `elicitation/create` request (a server asking the user for input through the client), is meant for non-sensitive information. The specification's API key example uses URL mode instead.

For ordinary input, the form parameters have three fields. `message` is a required string telling the user what information is being requested. `requestedSchema` is also required and describes the fields to fill in. `mode` is optional, and if you include it, `"form"` is the only value it can take.